One tool server at a catering business answers menu and pricing questions for two products: a quick quote widget and a long-running event-planning agent. The developer has sketched two copies of the server, expecting each product to need its own way of joining traces.

A single implementation covers both. The Claude API propagates OpenTelemetry trace context to MCP (Model Context Protocol) servers that are connected with the Messages API's MCP connector or with the Managed Agents MCP connector. With either connector, the server finds a W3C `traceparent` in `params._meta` of requests such as `tools/call` and places its spans (records of individual operations) under the API's spans.

The sending condition is also shared. The API includes the `traceparent` when the request to Claude carries a `traceparent` header, or when a destination, meaning a configured OTLP export endpoint, receives the request's spans.